Picture a Kubernetes cluster running both a billing service and several unrelated jobs, all with tokens from the issuer selected for a Linked billing (beta) app. If the app's match settings are broad enough to fit those jobs' tokens, `auth.claude.com` accepts them as well. Narrowing the settings as far as the back end allows closes that gap. The controls in the Claude Console are the claim conditions under **Advanced match options** and, for the `sub` claim, the **Subject pattern**.